**Enterprise skill paths for Claude Desktop Code sessions**

Enterprise skills, installed once per machine for all its users, load in Claude Desktop's local and SSH Code sessions from a path that depends on the platform of the machine where the session runs. Each skill gets its own folder containing a `SKILL.md` file:

```text
macOS:   /Library/Application Support/ClaudeCode/.claude/skills/<skill-name>/SKILL.md
Linux:   /etc/claude-code/.claude/skills/<skill-name>/SKILL.md
Windows: C:\Program Files\ClaudeCode\.claude\skills\<skill-name>\SKILL.md
```